Searching an organization's data assets and business glossary terms in natural language is one of the capabilities that the Collibra plugin lists in the Claude marketplace. It comes from Collibra's MCP server, the link between AI assistants and the enterprise data intelligence platform. Among that server's tools, the one named for data assets is `discover_data_assets`, and the one named for the glossary is `discover_business_glossary`.